**Installing a Claude Code plugin when all you have is its repository**

If someone points you to a plugin's git repository, first clone it and read the source, because Claude Code won't ask you to confirm this kind of install. Then open a terminal session on v2.1.337 or newer. The address can be GitHub `owner/repo` shorthand, a `git@` address, or an `https://` clone URL that contains no username. You may paste the address, but enter the command portion by hand, which is `/plugin install`:

```text
/plugin install your-org/deploy-helper
```